# Decision Guide: What to Ask the Bronto Connector to Produce

The Bronto connector in the Claude marketplace lets people question their observability data in plain language and then convert findings into monitors, saved searches and Investigation Reports. Which request fits depends on what the result is for. The capabilities below are those given in Bronto's listing.

**If you do not yet know where the data lives,** ask Claude to discover datasets and inspect their schemas, which describe the fields each dataset holds.

**If you need the individual records,** ask for a search of raw telemetry events. The connector allows this over any time range.

**If you need a summary,** ask for an aggregation. Counts, sums, averages and percentiles are available, and results can be grouped or split into time buckets.

**If teammates will want the same view again,** ask for a saved search. Claude can create one with tags and a custom visualization, and can find and re-run it later. The format choices are a timeseries, a top-list, a table or a geomap.

**If the finding should help whoever is on call,** ask for a monitor built on the query, with an investigation playbook attached. The playbook runs when the monitor fires, and Bronto's listing says this lets on-call staff begin from a diagnosis instead of a blank page. The monitor is created muted, so it pages nobody until it has been reviewed in Bronto.

One investigation can use several of these options together, for example an aggregation that is then kept as a saved search and also turned into a monitor.